**Clearing unknown and overdue filings in one pass**

A compliance tracker can hold entities whose filings show as `overdue` or whose status is `unknown`. To resolve these in sequence, the corporate-legal plugin in Anthropic's claude-for-legal repository steps through them individually, asking the user whether each filing was made and, if it was, on what date and for what fee. Each confirmed answer is written to the tracker before the next item comes up, and the user gets a summary once the list is finished. The entity-compliance skill calls this the bulk status sweep, started with:

```
/corporate-legal:entity-compliance --sweep
```